**Where a vault secret lands in an outbound request**

Claude Managed Agents (beta, header `managed-agents-2026-04-01`) stores third-party credentials in vaults, which are collections of credentials associated with an end user. One credential type, `environment_variable`, puts an opaque placeholder into the agent's sandbox under a variable name. The real secret replaces that placeholder when a request leaves the sandbox. This type is not yet supported with self-hosted sandboxes.

Two settings inside the credential's `auth` object govern the replacement, and they answer different questions. The `allowed_hosts` array in `networking` answers "for which hosts?" The optional `injection_location` object, which sits beside `networking`, answers "in which part of the request?" It holds two booleans: `header` covers request headers and `body` covers the request body. Neither setting depends on the other, so a host can be listed while the body remains excluded from substitution.

Of the two locations, the body carries the wider exposure, because payloads are frequently put together from whatever content the agent is handling. Most services expect an API key in a header anyway. Turning on `header` alone is therefore the narrower setup, and it limits substitution for that credential to header values.

A disabled location is left exactly as the client wrote it. The platform does not swap in the secret there, and it does not remove the placeholder either. If a header-only credential's placeholder appears in a request body, the third-party service receives the literal placeholder string. The same thing is seen when the destination host falls outside the credential's `allowed_hosts`.